**I typed `skills-ref` to validate my Claude custom skill and my shell can't find it. I assumed it came installed already?**

It doesn't come preinstalled, so you need to set it up yourself. `skills-ref` is the reference tool that checks a skill's `SKILL.md` frontmatter against the Agent Skills specification. Clone the `agentskills/agentskills` repository from GitHub, where the tool lives under `skills-ref`, and install it into a Python virtual environment by following the README there. That puts `skills-ref` on your `PATH` while the virtual environment is active. If you have installed it and the command is still missing in a new terminal, check that the environment is activated.